On her first day at a logistics company, a new engineer installs Claude Code and tries to sign in. She is told that her employer needs her to use a key, and she begins searching the company wiki for where to get one.

The message she sees is:

```
Your organization requires an API key. Create one, or ask your admin.
```

Claude Code offers the fix in its own sign-in flow. She goes to the `/login` prompt, looks at the Console sign-in options, and chooses **Create an API key**. That choice is the documented response to this error in Claude Code. The message also names a second route, which is asking her organization's admin.